# What goes in and what comes out: message batch data in the Claude PHP SDK

A message batch groups several Claude requests into one submission. PHP code handles batch data in two forms: arrays that it writes when submitting, and properties that it reads afterward. Setting the two next to each other makes the naming easier to remember.

| Side | Name | Where it lives | Role |
|---|---|---|---|
| Write | `customID` | request array | ID picked by the caller |
| Write | `params` | request array | settings for the message |
| Write | `maxTokens` | inside `params` | set beside `model` and `messages` |
| Read | `processingStatus` | batch | checked while polling |
| Read | `customID` | result entry | tells which request this is |
| Read | `result->type` | result entry | outcome of the request |
| Read | `result->message` | result entry | response, if the request succeeded |
| Read | `stopReason` | result's message | stop reason of the response |

On the writing side, a request consists of just the ID and the parameters:

```php
['customID' => 'req-1', 'params' => ['model' => 'claude-opus-5-6', 'maxTokens' => 1024, 'messages' => [...]]]
```

On the reading side, each entry that `$client->messages->batches->resultsStream($batch->id)` yields has `customID` and `result`.

The multi-word names in the table are camelCase, and the ID field capitalizes both letters of `ID`. The ID is also where the two sides differ. As a request key it may be written `customID` or `custom_id`, yet the result property is `customID` in both cases. A third form, `customId`, looks like ordinary camelCase but fails as a request key: it is passed along unaltered, which leaves the request with no `custom_id` at all.